Async tools are a stable Claude Messages API feature for answering slow tool calls right away and sending results later. The supported models are `claude-fable-5-2`, `claude-mythos-5-2`, `claude-fable-5-1`, `claude-mythos-5-1`, `claude-fable-5`, `claude-mythos-5`, `claude-opus-5-6`, `claude-opus-5-5`, `claude-opus-5`, `claude-opus-4-8`, `claude-sonnet-5-6`, `claude-sonnet-5-5`, `claude-sonnet-5`, and `claude-haiku-5-5`. Not every platform offers all of them; Amazon Bedrock, for instance, supports async tools on a smaller set than the Claude API does.